Retries in the Anthropic TypeScript SDK are spaced out, and the spacing has two possible origins. The fallback is a short exponential backoff that the SDK applies on its own. A failed response from the Claude API, such as a 429 Too Many Requests, can name the delay instead, and then the SDK waits for that amount of time before the next attempt. The response does so through its `retry-after` header.